**Q: `deconvolve_spatial` just returns the annotated AnnData, so I assign it to one variable?**

It returns three objects, so unpack all three. The function, a complete DestVI deconvolution pipeline in the spatial transcriptomics reference of the Bio-Research plugin's scvi-tools skill (anthropics/knowledge-work-plugins), gives back the annotated spatial AnnData, the CondSCVI model trained on the single-cell reference, and the DestVI spatial model:

```python
adata_spatial, ref_model, spatial_model = deconvolve_spatial(
    adata_spatial,
    adata_sc,
    cell_type_key="cell_type"
)
```

The returned `adata_spatial.obs` gains one proportion column per reference cell type, named `prop_` followed by the type, as in `prop_T_cell` or `prop_Tumor`. It also gains a `dominant_type` column holding the cell type with the highest proportion at each spot.